`web_fetch` on Claude Managed Agents (beta) accepts URLs from three kinds of tool result:

- the address of a web search result
- the text of a page it returned earlier, provided the page is not a PDF and the full URL is shown
- the text of a custom tool's result when Claude called the tool directly, unless the result is marked `is_error: true`

It does not accept URLs from MCP tool results, from the output of `bash` and the other sandbox tools, or from Claude's own output.